**Monitoring uptime for a Zoom webhook endpoint**

Keeping a webhook endpoint available matters because Zoom revalidates it automatically and disables it after repeated failures. For monitoring, the Express.js webhook server example in the partner-built Zoom plugin exposes a health check that answers 200 (`status: 'ok'`, timestamp, `process.uptime()`) when the server is healthy and 503 (`status: 'unhealthy'`, timestamp) when it is not. That check is the `GET /health` route, and its verdict comes from a stub function that always returns true until real checks are added:

```javascript
function checkDependencies() {
  // Check database connection, external APIs, etc.
  return true;
}
```